Cross-functional working groups, established early, marked the organizations where Anthropic had observed the smoothest Claude Code deployments. Anthropic reported this in its May 14, 2026 article "How Claude Code works in large codebases." The groups bring together representatives from engineering, information security and governance, who define requirements together and build a rollout roadmap.